**Is the Claude nonprofit discount a first-year promotion? I'm drafting a multi-year budget and need to know when it runs out.**

It isn't limited to the first year. The nonprofit discount on Claude's Team and Enterprise plans remains active as long as your organization maintains its nonprofit status.

A separate deadline sometimes gets confused with this one. An approval can expire if you have no Claude account under your verification email and don't create one within 30 days of being approved. That rule doesn't affect teams already on nonprofit pricing. For the figures in your budget, current prices are on Anthropic's nonprofit solutions page.